"What will this do to our bill?" asks an engineering manager whose team wants to run the live-service tests of the Claude Agent SDK for Python before adopting the library.

There is a cost, and the README in the repository's `e2e-tests/` directory flags it as important. The end-to-end tests make actual API calls to Claude, and those calls incur costs based on the user's Anthropic pricing plan. The same README gives a sense of scale: each test typically uses 1-3 API calls, the tests use simple prompts to minimize token usage, and the complete test suite should cost less than $0.10 to run. That figure is the README's expectation for one complete run, and the manager's actual charge depends on the team's own pricing plan.